A connector's page in Claude Tag is where an admin changes an existing connector, meaning where it applies and which credentials it holds. To open the page, go to **Organization settings > Claude Tag**, select the **Claude's connectors** tab under **Claude's access**, and select the connector. The page has two main parts. **Assign access** lists where Claude can use the connector, and the **Access from** table lists each credential Claude holds for the service. **Claude's access** appears once the **Enable Claude Tag in Slack** switch is on.